**Translation sheet: from toolset JSON to typed SDK entries**

Many teams draft a Claude Managed Agents configuration as JSON and then port it to their SDK language. A common draft for the `tools` array enables the built-in tools, lets the server evaluate each call through the `auto` policy, and turns off both web tools:

```json
{
  "type": "agent_toolset_20260401",
  "default_config": { "enabled": true, "permission_policy": { "type": "auto" } },
  "configs": [
    { "name": "web_fetch", "enabled": false },
    { "name": "web_search", "enabled": false }
  ]
}
```

The objects in `configs` need attention in Go, Java, C# and PHP, where each is built from a type specific to its tool. For the first object, that type is `BetaManagedAgentsWebFetchToolConfigParams`.

PHP uses a static constructor with a named argument:

```php
BetaManagedAgentsWebFetchToolConfigParams::with(enabled: false)
```

C# uses an object initializer, with a capitalized property:

```csharp
new BetaManagedAgentsWebFetchToolConfigParams { Enabled = false }
```

Java hands a built object to `addConfig`, with the settings in place of the ellipsis:

```java
.addConfig(BetaManagedAgentsWebFetchToolConfigParams.builder()...build())
```

Go wraps the per-tool value in a union struct and names the arm:

```go
BetaManagedAgentsAgentToolConfigParamsUnion{OfWebFetch: &anthropic.BetaManagedAgentsWebFetchToolConfigParams{...}}
```

The second object follows the same pattern with `BetaManagedAgentsWebSearchToolConfigParams`, and in Go it goes in the `OfWebSearch` arm. Both entries are needed, because disabling `web_fetch` alone leaves `web_search` enabled by `default_config`. Overrides for the other six tools use the Go arms `OfBash`, `OfRead`, `OfWrite`, `OfEdit`, `OfGlob` and `OfGrep`.